**Keeping a prompt on one connector tool while skipping approvals**

Suppose you run Claude in Chrome, a feature of the paid plans, in the mode that drops approval pauses and automatic checks, "Skip all approvals," but you still want to be consulted whenever a particular connector tool is used. Claude is built to request your go-ahead before every use of a tool carrying the right setting, with the warning that a scheduled task may finish without it. The connector tool setting that creates this exception is named "Always ask."